Human Connection, or Connection for short, is the dimension of the Creative Value Lens that covers the relationship a creative work facilitates. The lens comes from AI Fluency for Creative Work, a Claude Academy course, and names three kinds of value in total, with Creative Expression and Distinctiveness as the other two. Connection is also the dimension to which authenticity ties most directly.